Before an agent's tool loop exits, it should ask one more question: is any slow call still waiting for its final result? With async tools on the Claude Messages API, `claude-opus-5-6` may give the user an update and call no tool while a job is in progress. That is normal and doesn't end the work. The application waits for the job, then posts the outcome as a new `user` message:

```json
{ "role": "user", "content": [
  { "type": "tool_result", "tool_use_id": "toolu_01", "content": "Build finished with no errors." }
] }
```

The rule applies equally to loops that test for `end_turn` and to loops written as `while stop_reason == "tool_use"`.